# Worked example: planning a Claude Code rollout for a company on AWS

A software company runs on AWS and wants Claude Code usage billed there. Its administrator follows the five deployment decisions in order: API provider, settings delivery, enforcement, usage visibility, and data handling.

**Provider.** Amazon Bedrock is the provider for inheriting existing AWS compliance controls and billing, so the administrator picks it. A company on GCP would choose Google Cloud's Agent Platform for the same reason, and one on Azure would choose Microsoft Foundry.

**A feature gap.** Two teams ask for Code Review and Remote Control. Both Claude Code features require a Claude subscription, as do cloud sessions, cloud scheduled tasks, and the Chrome extension. The administrator adds a planning item: decide whether those developers also need Claude for Teams or Enterprise seats. Seat assignment, like SSO and SCIM provisioning, is configured at the Claude account level.

**Network.** Choosing Bedrock does not waive Claude Code's proxy and firewall requirements, which hold for every provider. The administrator notes that an LLM gateway is the option if the company later wants a single endpoint in front of multiple providers or centralized request logging.

**Settings delivery.** Managed settings carry organization policy to developer machines. On Bedrock, as on Google Cloud's Agent Platform and Microsoft Foundry, remote delivery of server-managed settings is available by running a self-hosted Claude apps gateway, which serves gateway sign-ins. The company prefers not to host one, so it uses a file-based or OS-level mechanism.

**Remaining work.** The administrator then decides which tools, commands, and integrations to allow, how to track spend and adoption, and reviews data retention and compliance posture.